**`ENABLE_SUBAGENTS` (guided demo, stage 2)**

`ENABLE_SUBAGENTS` is the `config.py` toggle for stage 2 of the guided demo in the Agent SDK Workshop, where one agent repeats one task over stages 0 to 3. Turning it on uses `AgentDefinition` and the `Task` tool from the Claude Agent SDK for Python. With those primitives in place, the agent delegates to specialists, which are the sub-agents that the toggle's name refers to.